The head of a game studio's tools team has two groups using Claude under the studio's Claude Enterprise plan. Designers write in the browser on claude.ai, and programmers work from a command line. He wants to know whether encryption with the studio's own key is available in both places.

It is. Customer-managed encryption keys (CMEK), which let an eligible Claude Enterprise organization encrypt certain new Claude data at rest with a key in its own cloud account, are generally available on claude.ai and in Claude Code in the terminal. The designers' surface and the programmers' surface are both named as places where CMEK is generally available. The studio still has to be eligible, and it gets started by asking its Anthropic account team for access.